Save the SDK for the second step of a SPIFFE test against the Claude API. Step one is pulling the workload's JWT-SVID, a signed JWT carrying its SPIFFE ID, straight from SPIRE Agent and reading its claims against your Workload Identity Federation rule. Step two is making a request with an Anthropic SDK, which exchanges the JWT-SVID for an Anthropic access token. You know the exchange worked when the `access_token` that comes back has the prefix `sk-ant-oat01-`.